dependency-updater is a subagent template for safe dependency updates, listed in the claude-automation-recommender skill of Anthropic's claude-code-setup plugin. Subagents are specialized Claude instances, each with its own context window and tool access. The skill recommends this one when `npm outdated` has results, when `npm audit` gives warnings about security advisories, or when packages are a major version behind. It updates dependencies incrementally with testing, using the sonnet model with Read, Write, Bash and Grep.